Priya runs the help desk software for a furniture retailer. Her support prompt has two blanks, one for the policy FAQ and one for the customer's question, but the shop hasn't launched, so she has no real questions to try. The Claude Cookbook notebook "Generate synthetic test data for your prompt template", published August 16, 2024, lets Claude make them up through the Claude API. Its Python function `format_prompt_template_for_synth_evals(prompt_template, examples=None)` wraps her template in a meta-prompt, meaning a prompt about her prompt. The meta-prompt asks Claude to construct a test case with a full, complete value for every double-bracketed variable.

```python
prompt_template = """<documents>
{{DOCUMENTS}}
</documents>
<question>
{{QUESTION}}
</question>"""
meta_prompt = format_prompt_template_for_synth_evals(prompt_template)
```

The function only builds the text. Sending it to the notebook's model, `claude-sonnet-5-5`, is a separate call.